`disableAutoUpdates` is a Claude Desktop setting whose behavior on offline installs changed in v19.28495.1 (2026-12-15), for third-party (3P) deployments. With the setting on, a packaged file that couldn't be installed led Claude to ask for a reinstall. In that situation the app no longer contacted Anthropic's download server. The change covered offline installs that have `disableAutoUpdates` turned on.